A finance manager at a small software firm receives a link from a colleague to a hiring analysis. It describes a company with $10M in cash weighing three senior engineers, and she wonders whether she can cite those numbers as a benchmark in her own budget meeting.

She should not. The document is `claude_agent_sdk/chief_of_staff_agent/output_reports/hiring_decision.md` in the anthropics/claude-cookbooks GitHub repository, and it is a sample output report for the chief of staff agent example built with the Claude Agent SDK. The company it analyzes, TechStart Inc, is made up, and its salaries, burn rates and runway figures are sample data. The file shows what a report from that example agent looks like: a budget impact analysis of a hiring decision, dated December 4, 2024. She can borrow its layout and fill it with her firm's actual figures.